**`compact-2026-09-04` and append-only compaction**

`compact-2026-09-04` is the Claude API beta for on-demand compaction. Without it, keep-tail and background compaction have no client-side form that is append-only, meaning one that leaves earlier history unedited. This matters for preserved thinking, since a replayed `thinking` block is checked against the conversation before it. If your own code summarizes or cuts older turns, either remove the thinking from the turns you keep or send `prefix_mismatch_behavior: "drop_block"` under `thinking.block_binding`, with the `thinking-binding-controls-2026-08-01` beta.